**`review_and_cleanup_skills(client, dry_run=True)`**

`review_and_cleanup_skills` is a Python helper defined in the Claude Cookbook notebook "Building Custom Skills for Claude", published October 15, 2025. It reviews the custom skills (expertise packages you upload through the Skills API) in your workspace and can remove the ones the notebook created. Its `dry_run` argument defaults to `True`, so a plain call only lists what would be deleted. Passing `dry_run=False` permanently removes those skills by calling another notebook helper, `delete_skill(client, skill["skill_id"])`, for each one. Here `client` is an `Anthropic` client from the Python SDK.

```python
cleanup_summary = review_and_cleanup_skills(client, dry_run=True)  # report only
# review_and_cleanup_skills(client, dry_run=False)  # permanent deletion
```